In the settings file of a self-hosted Claude Managed Agents server, `workflows.max_agents_per_run` is the count of agents that each new workflow run can start. A workflow run is the background execution of an agent-written script under dynamic workflows (beta), and by default one run can start 1,000 agents. Lowering the value and applying the change produces smaller runs, which limits spending further.